An Admin API key cannot be used to create a workload identity federation rule in the Claude API. The credential has to be an OAuth access token with the `org:admin` scope, obtained from `ant auth login --scope org:admin` or from a workload identity federation rule. With curl, that token travels as the bearer value next to a JSON content type and a version header:

```bash
-H 'Content-Type: application/json' \
-H 'anthropic-version: 2026-10-21' \
-H "Authorization: Bearer <token>"
```

These headers go on a POST to `https://api.anthropic.com/v1/organizations/federation_rules`, the beta Create Federation Rule endpoint.